**Overriding settings without disturbing other users of a shared Java client**

A shared Claude API client may serve many parts of a program, so changing its base URL or retry count for one task must not leak into the rest. The Anthropic Java SDK handles this by returning a separate object that carries the new settings while the original client or service keeps its own. Below, only requests sent through `adjusted` use `https://example.com` and 42 maximum retries. The method is `withOptions()`, callable on any client or service.

```java
AnthropicClient adjusted = client.withOptions(optionsBuilder -> {
    optionsBuilder.baseUrl("https://example.com");
    optionsBuilder.maxRetries(42);
});
```